Prompt caching and fast versions of Anthropic models are the two Anthropic API features that Cursor co-founder Michael Truell named as mattering for agentic coding, in which AI agents carry out programming tasks. In his Q&A with Anthropic, Truell said, "Prompt caching is incredibly important for models doing longer and longer range work." Access to the fast model versions, he said, had been big for making coding agents useful.